A logistics manager hears that his developers plan to give Claude knowledge of the warehouse's own procedures, and he asks what they are actually going to build. The answer is a skill. The skill-development skill in Anthropic's plugin-dev toolkit for Claude Code plugins defines skills as modular, self-contained packages that extend Claude's capabilities by providing specialized knowledge, workflows and tools.

It offers a comparison that a manager will recognize: skills are like "onboarding guides" for specific domains or tasks. In its account, they transform Claude from a general-purpose agent into a specialized agent, one equipped with procedural knowledge that no model can fully possess. For the warehouse, that means the steps particular to its operation would be written into a self-contained package that Claude draws on for that domain.